Opsera DevSecOps is a plugin listed in the Claude plugin marketplace on claude.com. Its listing describes it as an AI-powered DevSecOps agent, meaning an agent for security work within software development and operations. According to that listing, the agent analyzes a codebase for three kinds of problems: security vulnerabilities, architectural risks and compliance gaps.